The Launch Radar managed-agent template, part of Anthropic's claude-for-legal repository, triages upcoming product launches for legal attention, and its README states that it is not a production-ready agent. Five steps come before a team should trust it. The team points it at their launch tracker, loads their risk calibration (the product counsel's settings that the triage classifies launches against), sets the scan cadence, and runs an evaluation. The product counsel then reviews the first few outputs against their own read of the same tickets.